**Where does OTEL_RESOURCE_INCLUDE_HOST go for Claude Desktop SSH sessions, laptop or server?**

It goes on the server, meaning the remote machine that the SSH session connects to. Open the managed settings file that the session reads there, find the `env` block that turns telemetry on, and add the variable to that block:

```json
{
  "env": {
    "CLAUDE_CODE_ENABLE_TELEMETRY": "1",
    "OTEL_RESOURCE_INCLUDE_HOST": "1"
  }
}
```

Keep your exporter and endpoint keys in the same block. The setting supplies the `host.name` and `host.id` attributes, with `host.name` appearing in the resource block only. Check the version as well: the copy of Claude Code that the SSH session runs has to be v2.1.326 or later.